**Can a 4.x Claude model take part in an executor and advisor setup?**

Five can: `claude-opus-4-8`, `claude-opus-4-7`, `claude-opus-4-6`, `claude-sonnet-4-6` and `claude-haiku-4-5-20251001`. The remaining supported models are `claude-opus-5-6`, `claude-opus-5-5`, `claude-opus-5`, `claude-sonnet-5-6`, `claude-sonnet-5-5`, `claude-sonnet-5`, `claude-haiku-5-5`, `claude-fable-5-2`, `claude-fable-5-1`, `claude-fable-5`, `claude-mythos-5-2`, `claude-mythos-5-1`, `claude-mythos-5` and `claude-mythos-preview`. These are the models of the advisor tool, a beta Claude Platform feature in which a working executor model consults an advisor model. Whichever two you select still have to make up a valid executor and advisor pair.